Some requests need data behind NCBI E-utilities that no more specific Claude Science skill handles. For those cases, Anthropic's research app offers a toolkit skill spanning every NCBI Entrez database, namely PubMed, Gene, Nucleotide, Protein, SRA, Taxonomy, Assembly, and BioProject. That skill is `biopython` (Bio.Entrez), listed among the broader Python toolkits meant for exploratory work across several sources.